Four requests reached the internal tools developer at a regional accounting firm on Claude Enterprise. Partners want Claude spend billed back to each engagement code. The tax group wants a single number covering all of its claude.ai projects. The practice-management system owns the codes, and claude.ai should agree with it. Finally, nobody has time to label so many projects one by one.

All four are cases for project tags, which are in beta for Claude Enterprise. A project tag is a label on a claude.ai project, such as `cost_code` set to `CC-2075`. Tags suit charging spend back to a cost center, a client-matter number or another code; totaling a group of projects; keeping claude.ai matched to codes held in another system; and organizations with too many projects to tag by hand. The developer sets them from the firm's system through the Admin API.